Rillet's plugin in the Claude marketplace gives Claude both read and write access, which lets Claude take action directly in a user's books. The listing pairs that access with an approval path: any entry that Claude creates "can route through Rillet for you to approve before it posts, with a full audit trail." The wording is "can route", so the listing describes approval as something available for those entries.